Voice mode in the Claude apps lets you speak to Claude and listen to its answers, and it suits five kinds of use especially well. Daily planning is one: Claude briefs you on what's coming up while you get ready. Learning is another, through conversation while commuting, exercising or doing chores. It also supports creative thinking out loud when typing would slow you down, practice for interviews or important conversations, and capturing ideas the moment they occur to you.